**Q: If I leave options out of `drawParticipant` in the Zoom Layers API, what values does it fall back to?**

For `drawParticipant`, the Zoom Apps SDK Layers API method that places a participant's video on the canvas, the horizontal and vertical positions `x` and `y` default to `"0px"`. Both `width` and `height` default to `"100%"`, with the aspect ratio maintained. The stacking order `zIndex` defaults to `1`, and higher values are drawn on top. The `cutout` shape (v5.9.3+) falls back to the context default, which the `defaultCutout` option of `runRenderingContext()` sets. Finally, `cameraModeMirroring` (v5.13.5+), which mirrors the video in camera mode, defaults to `false`.